Harmful material is one subject on which a Claude user can make a complaint to Anthropic, and other aspects of the online safety standards are another. Both kinds of complaint go through the same place: a link that Anthropic publishes in its Claude Help Center article about compliance with Australia's Digital Industry Standard (DIS Standard).